**Limits on a long-lived connection**

A platform engineer designs a worker pool that keeps Amazon Redshift connections open for reuse. He asks how long each can live, whether workers can share one in parallel, and how to shut one down.

The redshift-api skill reference in Anthropic's claude-tag-plugins repository sets out the rules for Amazon Redshift Data API sessions, the reusable connections identified by a `SessionId`. A session times out after `SessionKeepAliveSeconds` of inactivity, with a maximum of 24 hours. It also has a hard 24-hour lifetime, after which in-progress queries are killed, so long work should not start near that limit.

Parallel sharing does not work, because a session runs one query at a time. The previous statement must finish before the next is submitted with the same `SessionId`.

There is no explicit close action; the engineer simply stops using a session. Each cluster or workgroup allows up to 500 sessions, and exceeding that returns `ActiveSessionsExceededException`.